**When an MCP App hides Claude's chat surface**

If a widget covers the conversation with a solid block of color, one cause is an opaque background on its root elements. Painting either `<html>` or `<body>` is enough to block the chat surface, although the frames Claude places around MCP Apps are already see-through. The fix is to set the two elements explicitly to `transparent` in the app's stylesheet:

```css
html, body { margin: 0; background: transparent; }
```